To send a ticket to the right team, routing code needs the category label as a clean value, free of the sentence that describes the request. A Python pattern can lift just that label from Claude's reply text, here stored in `summary_and_intent`:

```python
import re

intent_match = re.search(r"<intent>(.*?)</intent>", summary_and_intent, re.DOTALL)
intent = intent_match.group(1).strip() if intent_match else ""
```

This works because the classification prompt has Claude enclose every part of its answer in its own XML tags, `<summary>` for the one-sentence summary and `<intent>` for the label.